The team behind a live sports-commentary assistant has picked a newer Claude model, rewritten the system prompt for it, and wants to keep the fast responses it pays a premium for. Its draft script makes one call that sets only the model ID, with the prompt to follow later.

On Claude Managed Agents (beta), the update should send `model` as an object holding the new ID plus every chosen setting, since the whole value is replaced and omitted settings reset. For example:

```json
{"id": "claude-opus-5-6", "effort": "medium", "inference_geo": "us"}
```

Here `effort` sets the effort level and `inference_geo` pins where inference runs. Keeping fast mode takes `speed` set to `"fast"` as well, on a model that supports it; left out, it becomes `"standard"`. The rewritten prompt belongs in that same update, as does any change to the advisor, a second model that the agent consults.